**Q: How does `claude plugin eval` turn grader results into pass or fail? And why does each case run more than once?**

Claude Code repeats each case three times by default, because a single run of a non-deterministic agent tells you little. Scoring happens in two steps. A run scores the fraction of its graders (pass/fail checks) that passed, weighted if you've set weights. The case then scores the mean of its runs. For example, with two unweighted graders, runs scoring 1.0, 1.0 and 0.5 average about 0.83. The case passes when its score meets the `--threshold` option, whose default is `1.0`, so that example case would fail at the default threshold.